**Q: We've always loaded managers and support folks the same as everyone else. I figured Anthropic's capacity-plan skill would use one utilization number across all roles too. Does it?**

It doesn't. The capacity-plan skill in the Operations plugin of Anthropic's knowledge-work-plugins repository sets its target utilization, the share of capacity to allocate, by role type.

Managers get a target of 60-70%. The skill attributes this to management overhead, meetings and 1:1s.

On-call or support roles get a lower target still, at 50-60%. The reason given is that interrupt-driven work is unpredictable.

Both ranges sit below the 75-80% that the skill sets for individual contributors and specialists, so a support role carries the lowest planned load of the three role types.